**I registered our AWS KMS key in the Claude Console. Is my Claude Platform on AWS workspace using it now?**

Registration is only the first of two steps; you still have to attach the key. Both happen on the Data retention page, `platform.claude.com/data-controls/retention`, and the dropdown menu at the top decides which one you see.

With **Organization** selected, the page shows the **Encryption keys** section, where someone with the Admin role registers AWS KMS keys. That's the part you finished. Now switch the same dropdown to the workspace you want, and pick the registered key under **Encryption key** (singular) to attach it to that workspace.